Noor, a graduate student running simulations, saw a failure notice from her safety script and relaxed, assuming that the failure had halted the shell command Claude Code was about to run. The notice read `PreToolUse:Bash hook failed`, with her script's error text underneath.

She misread it. Her script is a `PreToolUse` hook, a user-defined shell command that fires before a tool executes. In the transcript view, opened with `Ctrl+O`, a `PreToolUse:<tool> hook failed` notice with the hook's stderr under it marks a non-blocking error: the hook didn't stop the call. Noor should read that stderr and fix the script.

The absence of a notice isn't proof of success either. On some events, such as `Notification`, no notice appears when a synchronous command hook fails. For those, the debug log has execution details, and running `/debug` mid-session enables logging and gives the log path.